**Can an automated system ever trigger an Access Transparency event?**

In one case. When Anthropic's automated processing initiates preservation of your content, it generates a `cmek_preserve` event, which is a preservation record. CMEK stands for customer-managed encryption key. No other Access Transparency event can be initiated by automated processing.

Keep it distinct from `anthropic_access`, the activity that Access Transparency on Claude Platform writes to the Compliance API Activity Feed when an Anthropic employee views your retained covered content. Routine automated work, including model serving, safety classifiers and abuse-detection pipelines, never produces `anthropic_access`. So `anthropic_access` marks a human view, while `cmek_preserve` marks a preservation, which an automated process may have started.